**HIPAA configuration and LLM gateway sessions in Claude Code**

The HIPAA configuration does not extend to Claude Code sessions that go through an LLM gateway, a service on an organization's infrastructure that forwards Claude Code requests to a model provider. Such sessions aren't eligible for it. An administrator can still restrict features for gateway sessions with keys in the managed settings file. Those keys have two limits: setting them doesn't make a session eligible for the HIPAA configuration, and they don't cover everything that the configuration changes.